**`sandbox` in a team's Claude Code settings**

The `sandbox` object in a repository's `.claude/settings.json` sandboxes the commands Claude Code runs. `"enabled": true` turns it on, `filesystem.allowWrite` lists paths that commands may write to, and `network.allowedDomains` lists domains that are pre-allowed. The example makes the build directory `/tmp/build` writable and pre-allows npm's registry along with `*.example.com`. These values show the shape of the keys and aren't a recommended baseline.

```json
{
  "sandbox": {
    "enabled": true,
    "filesystem": { "allowWrite": ["/tmp/build"] },
    "network": { "allowedDomains": ["registry.npmjs.org", "*.example.com"] }
  }
}
```